**`agentCoreRoleName` and `vpcId`**

`agentCoreRoleName` is a required CDK context variable (a setting passed at deploy time) in the archived anthropics/riv2025-long-horizon-coding-agent-demo repository, and its value must be `claude-code-agentcore-role`, the IAM role for the agent's container. `vpcId` is the variable that points the stack at an existing VPC. When `vpcId` is left unset, the stack creates a new VPC, a default that the Developer Onboarding Guide marks with the words "don't do this".